Clearing the cached token on exit is part of how the Zoom plugin's Server-to-Server OAuth Redis example stops. On receiving `SIGTERM` or `SIGINT`, the app first runs `redis.del('access_token')`, then calls `server.close`, and inside that callback calls `redis.quit`, whose own callback runs `process.exit()`. All of these steps belong to one async function that the example, "S2S OAuth with Redis Caching (Production Pattern)", names `cleanup`.